A fitness coaching agent saves notes on each client to local files that are copied back to lasting storage. The developer expects a copy every 15 seconds, but sees long gaps whenever the agent is not using tools. He also wonders whether removing a local note erases the stored one.

Two `EnvironmentWorker` options cover this for self-hosted sandboxes in Claude Managed Agents (beta), where attached memory stores have local copies.

`memory_sync_interval` in Python (TypeScript: `memorySyncIntervalMs`; Go: `MemorySyncInterval`) is the minimum time between two syncs while the session runs, 15 seconds by default. No timer drives it. The worker checks the interval after each call to a tool that runs in his sandbox, which accounts for the gaps.

`memory_sync_deletions` (TypeScript: `memorySyncDeletions`; Go: `MemorySyncDeletions`) decides whether files that the agent deletes locally are deleted from the store too.